**One failure path for an app that calls several models**

An app routes some conversations to Claude Sonnet 5.6 and others to Claude Haiku 5.5, and wants invalid thinking handled identically. Left to defaults, a failed prefix check (content before a thinking block changed) is a 400 error on Claude Sonnet 5.6 but only a possible 400 error on Claude Haiku 5.5. To get a rejection each time, with the first invalid block identified, send the Claude API beta header `thinking-binding-controls-2026-08-01` and set `thinking.block_binding.prefix_mismatch_behavior` to `"error"` on every request. A missing or `null` value restores the model-dependent result.